Two agents called "Quote Builder" now sit in the account of a landscaping-estimates startup. The first came from a one-off `ant beta:agents create` command. The second appeared when a developer wrote a file with identical settings and synced it, expecting the file to take over the original.

`ant apply`, in Anthropic's `ant` CLI (2.18.0 or later), cannot adopt a Claude Managed Agents resource that was created another way, whether in the Console, with `ant beta:agents create`, or with an SDK. A file describing such a resource creates a second one.

The team has to choose. They can treat the file-created agent as the real one and read its ID from `claude-lock.json`, where `ant apply` records IDs. Or they can keep the original outside the files, update it with `ant beta:agents update --agent-id ... --version N`, and reference it by its `agent_01...` ID.